**Our OpenTelemetry collector is set up in the Enterprise Admin Console. Does Claude Code's telemetry get relayed through Anthropic before it reaches us?**

No. Once an administrator fills in **OTLP endpoint** in the Enterprise Admin Console, Claude Code in the terminal sends OpenTelemetry data straight from the developer's computer to that collector. Anthropic isn't in the path. The data consists of metrics and logs, plus traces when **Export traces** is on. With that setting off, the collector gets no traces.

Content such as prompts and responses is a separate choice under **Content capture**. Also, not every session sends to the collector: a `claude ssh` session, for example, sends nothing. A developer can check a given session by running `/status` and reading the **Telemetry** row.